Stuck on a lesson, a nurse educator named Paolo stops browsing Claude Academy and types a full question to Claude with the Ask Claude button in the corner of the page. He wonders how his question gets connected to relevant Academy pages.

Questions asked of Claude from that button, or from the search box, are matched to pages the same way as Academy's semantic search, which ranks pages by meaning. The text is sent to Google Cloud, one of Anthropic's service providers. This applies only if semantic search is available for the user's organization.

To see which companies Anthropic uses as service providers, Paolo can read the list at trust.anthropic.com/subprocessors.